Event organizers build conference agendas with a tool that runs on Google Cloud and splits work between Claude Opus 5.6 and Claude Haiku 4.5. One organizer asks to hold the bucket where its safety data is stored, and the developer has two Google Cloud offerings with similar names to choose from.

The one to choose is Claude Models on Google Cloud (Anthropic managed). Enterprise Frontier Safeguards (EFS), the feature that puts an eligible customer's safety data in a bucket held by the vendor or the customer, is supported there for customer traffic on a list of Opus, Sonnet and Haiku models that includes both of these. It is in beta on the Messages API.

Claude Models on Google Cloud (Google managed) would force a model change, since it lists only Claude Fable 5.2, 5.1 and 5. With Anthropic's approval to offer EFS, the developer follows "Setup on other platforms".